**Okay, I'm lost. Claude's usage report gives me several kinds of tokens per row, and my cost report gives one amount per model. What do I divide by what?**

Break the cost report down further by adding `token_type` to its grouping in the Usage and Cost Analytics API:

```
GET /v1/organizations/analytics/cost   group_by[]=model  group_by[]=service_tier  group_by[]=token_type
```

Every value of `token_type` is the name of a field in the response from `GET /v1/organizations/analytics/usage`. That response has fields such as `uncached_input_tokens`, `cache_read_input_tokens` and `output_tokens`. A cost row whose `token_type` is `output_tokens` is therefore divided by the `output_tokens` count on the usage row for the same model, service tier and date range. The amount is in cents, so the result is cents per token for that token type.